**What exactly goes in the AppArmor profile that lets bubblewrap work for Claude Code's Bash sandboxing on Ubuntu?**

Run this in a terminal to create a profile allowing user namespaces for `/usr/bin/bwrap`:

```bash
sudo tee /etc/apparmor.d/bwrap > /dev/null <<'EOF'
abi <abi/4.0>,
include <tunables/global>

profile bwrap /usr/bin/bwrap flags=(unconfined) {
  userns,
  include if exists <local/bwrap>
}
EOF
```

If `/etc/apparmor.d/bwrap-userns-restrict` exists, also disable it with `sudo ln -s /etc/apparmor.d/bwrap-userns-restrict /etc/apparmor.d/disable/`. Then load your profile with `sudo systemctl reload apparmor` and restart Claude Code. Until you remove the profile, programs besides Claude Code can use bubblewrap to bypass Ubuntu's security restriction on user namespaces.